A marketing director wants to send some customer information to an outside advertising partner and tells counsel it is routine. Counsel would like that assumption tested before launch.

When the pia-generation skill in Anthropic's claude-for-legal privacy-legal plugin prepares a Privacy Impact Assessment (PIA), it covers regimes that regulate disclosures, such as CCPA/CPRA and other US state privacy laws. Where one of them applies, Claude is told to check whether any data flow looks like a "sale," "share," or other regulated disclosure under the currently operative statutory definitions.

The skill singles out this very kind of arrangement: "Third-party advertising is a recurring trap." It does not declare the answer in advance. It tells Claude to research whether third-party advertising falls within the regulated category for the applicable regime and to cite primary sources, leaving verification to the attorney.